**Activity Feed results by Compliance API key type**

The Compliance API Activity Feed began returning more to some keys on December 8, 2026. Keys restricted to one organization started to receive sign-ins, sign-outs, and changes to the parent organization's security settings, with the change reaching parent organizations gradually. Keys for the parent organization saw the same activities as before. For paging, note that a page can hold fewer than `limit` activities, so a client continues until `has_more` is `false`.